Structured rollout programs and centers of excellence are how successful AI pilots spread across a business, according to Anthropic. This expansion comes last in Anthropic's three-step approach to enterprise AI transformation, following the steps of laying the foundation and launching a pilot. The Enterprise AI Transformation Guide calls it "Scale impact."